**Q: I came across something called "Claude Code for State and Local Governments." Is that a product, a whitepaper, or what?**

It is a webinar from Anthropic, available on demand. "Claude Code for State and Local Governments" was billed as a live, demo-first session, meaning it is built around demonstrations of the tool at work. Its subject is how SLED teams use Claude Code, Anthropic's agentic coding tool. SLED stands for state, local and education, and the teams in question are IT and digital services groups. The session covers two kinds of work: understanding legacy systems and changing them safely, and shipping new constituent-facing services. Anthropic describes the pace of that delivery as "in days instead of quarters."